To make a user a member of a Workspace with a chosen role through the Claude API, send a POST request to that Workspace's members path under `/v1/organizations/workspaces`:

```
POST /v1/organizations/workspaces/{workspace_id}/members
```

Replace `{workspace_id}` with the ID of the Workspace that the person should join. The operation behind this method and path is named Create Workspace Member, and it is one of the Claude API's beta organization endpoints.